**`user.custom_tool_result`: one per request**

`user.custom_tool_result` carries a custom tool's output back to a Claude Managed Agents session (beta). When answering calls from the threads of a workflow run, send each tool result in a request of its own. The server refuses a whole request when it refuses one of its events, so a single late result would take the others down with it.

In Python, with `answers` as your own list of call ID and text pairs:

```python
for call_id, text in answers:
    try:
        client.beta.sessions.events.send(
            session_id,
            events=[
                {
                    "type": "user.custom_tool_result",
                    "custom_tool_use_id": call_id,
                    "content": [{"type": "text", "text": text}],
                },
            ],
        )
    except anthropic.BadRequestError as error:
        print(f"Refused: {error.message}")
```